`disableAllHooks`, a Claude Code setting, and `allowManagedModsOnly`, an organization's option, can each stop a mod, which is a plugin whose event handlers run inside Claude Code. Neither one removes the plugin when it does so. The plugin stays installed, and its skills, commands, agents, and MCP servers still load.